**Finding which roles an Anthropic RBAC Group has**

Attaching RBAC (role-based access control) Roles to an RBAC Group is done in the admin settings, and the API behind Anthropic's Terraform data source for groups treats those attachments as read-only. A Terraform configuration can still see which roles a group has. The RBAC Role IDs come back as a List of String in `role_ids`, an attribute of the `anthropic_rbac_group` data source in the public beta Anthropic Terraform provider.